Claude's 5-minute prompt cache TTL (time-to-live) counts from the start of the request. If an agent blocks on tool calls or subagent requests that run longer than 5 minutes, the parent's cache expires before the result comes back. The next turn then has to rewrite the cache at 1.25× the normal input price, or 2× for a 1-hour cache, instead of paying the cheap read price. For such cases Anthropic suggests considering a 1-hour TTL on the prefix.